An event organiser at a large company needs several colleagues he has never met: someone in a finance role to discuss the budget, someone who knows video production, and the manager of a speaker he wants to invite.

The people-finder agent in the Glean plugin for Claude handles lookups like these. It finds people by role, expertise, activity or organizational relationship. His three needs fall under three of those headings: the finance contact is a search by role, the video specialist is a search by expertise, and the speaker's manager is a search by organizational relationship. The agent works from employee search and activity signals. It is one of six agents included in the Glean plugin, listed in the Claude plugin marketplace on claude.com.